**A `403` when setting a session metadata key**

Setting a session metadata key can fail with `403` on a self-hosted Claude Managed Agents server. This happens when the server forwards that key to other services, through request headers or agent tokens, and the caller has the `user` role. Since those services might depend on the forwarded values, `user` is the right role for anyone you don't trust to pick them. People you do trust can set the keys to any value if you give them `developer`.